**Q: We spent weeks tuning our effort level on Claude Opus 5.5. The level names mean the same thing everywhere, so we can carry the setting straight over to Opus 5.6, right?**

That assumption doesn't hold. Effort, set with `output_config.effort` in the Claude API, is the main control for how much the model thinks, but a given level doesn't produce the same amount of thinking on Claude Opus 5.6 as it does on Claude Opus 5.5. Your tuning has to be rechecked.

Begin at `medium`, the default on Opus 5.6, and run several levels against your own tasks. Include `low` in the comparison. For each level, compare three things: output quality, tokens used, and cost per task.